Committed versus completed story points across the last 5–10 sprints, shown as bars with an average line, make up the velocity chart specified for Canopy, a JIRA-like project management app. Progress within a single sprint gets a separate burndown chart: remaining story points plotted against sprint days, an actual line set beside a gray dashed ideal line, and markers for scope changes. Both charts are part of the reports dashboard in `prompts/canopy/BUILD_PLAN.md`, kept in Anthropic's archived GitHub repository anthropics/riv2025-long-horizon-coding-agent-demo.